**Q: I've supervised for years and trust my third-year students. Surely I can switch off every review requirement in the legal-clinic plugin if I want to?**

Not every one. The `build-guide` skill in the legal-clinic plugin (anthropics/claude-for-legal) treats three review gates, the rules that route work to the supervising attorney, as non-negotiable. Each is marked "always supervisor — cannot override":

- Client letters that give substantive advice or bad news
- Draft filings to a court or agency
- Status updates to a court

Claude is told to flag these as fixed when walking you through the review table. The gates you can configure are the routine ones, such as those for internal memos and routine client letters.